An analyst at a small logistics firm already uses Claude Code and keeps much of her work in DuckDB. She wonders whether someone has packaged DuckDB abilities for her coding assistant, and whether such an add-on would come from the DuckDB side or from an unrelated developer. The answer is DuckDB Skills, a plugin for Claude Code. Its listing in the Claude plugin marketplace on claude.com names the DuckDB Foundation as its maker and describes it as "DuckDB-powered skills for Claude Code." That settles both of her questions: the plugin targets the tool she already works in, and the DuckDB Foundation made it. She can find it at https://claude.com/marketplace/plugins/duckdb-skills, where the listing also has a "View source" link to the plugin's source.